During testing of a virtual classroom made in Unreal Engine, a QA analyst named Samuel sees a Zoom meeting call behave in a way he cannot classify as a bug or as intended. The page he has been reading names the method but leaves him unsure what it should do.

The Meeting SDK Unreal Guide in the partner-built Zoom plugin for Claude addresses how to read that material. It advises treating the Unreal wrapper docs as mapping docs, then cross-checking behavior against the Zoom Meeting SDK Windows/native references for base semantics, meaning the underlying behavior of a call.

The advice gives Samuel two steps in order. He first uses the wrapper docs as a map to locate the method in question. He then opens the Meeting SDK Windows/native references and compares what they describe with what he observed before filing his report.